**Q: Before enforcing Inference hooks, how can I tell whether my server would block everyone, and how slow it is?**

Use **Test connection** in the endpoint dialog box in claude.ai (Claude Enterprise only). Claude sends a synthetic test prompt to your AI security server, and a successful result says whether the verdict was allow or deny. That exposes a deny-everything default before you start enforcing. You also get the round-trip time that Anthropic measured for that single request, made on a new connection with the handshake included.

The test uses the URL and headers that are in the form at that moment, not the saved ones. Type any stored header values back in before you run it.